Before any ARN goes into the add-key dialog, confirm that the AWS KMS key's policy names the organization you're actually configuring. Claude Platform and Claude Enterprise both make this easy during setup of customer-managed encryption keys (CMEK) by displaying the expected value in the dialog box. Open the key policy, look for that value in it, and only then paste the ARN. The value on screen is labeled **Organization ID for the key policy**.